At a company that makes control-room displays, a support engineer is investigating why some participants' video never appears on a large grid. She wants the app to record a reason each time it happens.

The Zoom Windows Meeting SDK reports this in Custom UI mode through `ICustomizedVideoContainerEvent`. One of its required methods fires when video subscription fails for an element:

```cpp
void onSubscribeUserFail(ZoomSDKVideoSubscribeFailReason fail_reason, IVideoRenderElement* pElement) override;
```

The first parameter carries the reason, and the second identifies the affected video render element. According to the partner-built Zoom plugin's Virtual Method Implementation Guide (anthropics/knowledge-work-plugins, for SDK v6.7.2.26830), `ZoomSDKVideoSubscribeFailReason` has six values: `ViewOnly`, `NotInMeeting`, `HasSubscribe1080POr720`, `HasSubscribeTwo720P`, `HasSubscribeExceededLimit` and `TooFrequentCall`.

She asks the developers to log `fail_reason` inside this callback, so that each failed subscription is recorded with one of those six values.